The social-content-engine skill in Anthropic's Small Business plugin includes a tier check for cases where Claude is unsure whether the user has HubSpot Marketing Hub Professional. Claude is to make this call and look at `subscriptionType` on the account:

```
GET /crm/v3/objects/companies?limit=1
```

If HubSpot returns a 403 on social endpoints, the skill supplies the message to give: "HubSpot campaign staging requires Marketing Hub Professional. Your current plan doesn't include it. I can export a scheduling CSV instead — would that work?"